Diego, an admin at an architecture firm, wants to link Claude to the firm's cloud role. A colleague elsewhere told him where to click, but the entry isn't in his left navigation under **Claude Tag**.

The page he wants is **Federated agent access**, and it can be absent for two reasons. The navigation item is hidden from channel managers and from admins whose Claude Tag permission covers specific channels only, because connecting a system needs full Claude Tag management permission. Separately, the feature isn't available to organizations whose compliance configuration excludes it; a dialog message containing "isn't enabled for your organization yet" is another symptom.

To tell which applies, Diego asks an organization Owner, or an admin with full Claude Tag management permission, to open the page. If it's missing for them too, the organization's compliance configuration excludes the feature.